A sports league wants its scheduling staff to discuss draft fixture lists with Claude while everyone else is stopped. The developer needs to know which team each requester belongs to and has sketched only two branches: member or not.

Inference hooks, available only to Claude Enterprise organizations, send `actor.groups` in the frames posted to the league's AI security server. Three cases need handling. A list of objects gives one group `name` per object. An empty list means the user is in no groups. Null or absent means the groups aren't known, which must not be read as an empty list and needs a default policy.

```python
groups = frame["actor"].get("groups")
if groups is None:
    policy = UNKNOWN_GROUPS_POLICY
elif not groups:
    policy = NO_GROUPS_POLICY
else:
    policy = policy_for([g["name"] for g in groups])
```